**Dynamic workflow (Claude Code)**

A dynamic workflow is a script that runs many subagents at once in Claude Code. You describe the task, and Claude writes the script for it, so you do not author the script yourself. Once started, it runs in the background and you can keep working. Dynamic workflows suit broad jobs such as a codebase-wide audit or a large migration.